Reviewing a services agreement, a lawyer at a construction firm hits a type of clause that his team's playbook never mentions. There is no stated position and no fallback to compare it with. In that case the escalation-flagger skill, from the commercial-legal plugin in Anthropic's claude-for-legal repository, instructs Claude not to guess the threshold.

Claude instead asks the reviewing attorney whether this class of issue should escalate. It also offers to record the answer in the practice profile at `~/.claude/plugins/config/claude-for-legal/commercial-legal/CLAUDE.md`. The purpose of writing it down is consistency: future reviews that meet the same kind of term can rely on the recorded answer, since that file is where the plugin's escalation calibration lives.